**Q: What has to be checked before turning a subagent into a tool with single-agent-loop-kit?**

Eval coverage. Step 4 of the skill in Anthropic's single-agent-loop-kit first runs this for the subagent:

```bash
python3 <skill folder>/scripts/chain_coverage.py <traces file> .claude/hillclimb/<flow> baseline --exclude <router> --agent <name>
```

Each chain of agents that the script lists needs a baseline task that runs the whole chain and grades its end. Next comes the "Break map" in `PLAN.md`, read for the rows this kind of change can cause. When a chain or break that the change touches has no task, the skill says to stop and say so. A chain must have its task before the change; a gap in the break map is the person's call. The skill's reasoning: "A change measured on an eval that cannot see its chains has not been measured."